A new user of Claude for Financial Advisors has tools to connect, since this Claude Cowork plugin draws live data from the firm's existing software through third-party connectors. One skill guides the advisor through making those connections, and it also learns about the firm, its tech stack and the pain points of the advisor's daily work. That welcome-and-setup skill is named onboarding.